**Q: I updated my agent in Claude Managed Agents with one changed tool entry, expecting a merge. What actually happens to the others, and to sessions already running?**

No merge takes place. In Claude Managed Agents (beta), an agent update overwrites the entire `tools` array (`Tools` in the C# and Go SDKs). Every entry you want to retain has to be in the update. If your agent has the built-in toolset plus a custom tool named `lookup_order`, and you only want to change the toolset's settings, send the `lookup_order` entry again alongside the revised toolset.

Sessions that already exist are unaffected, because an agent update reaches new sessions only. Tightening an existing session is a separate step: you update that session's own tools while the session is `idle`.